# Worked example: rereading an earlier answer while Claude Code keeps working

Priya runs Claude Code v2.1.335 on a MacBook in Ghostty, inside a git repository, with a window 140 columns wide. She has enabled fullscreen rendering, a research preview, with `/tui fullscreen`. Claude is partway through a long refactor when she decides to reread an earlier explanation.

She scrolls up. This pauses auto-follow, the behavior that tracks new output, so the streaming response leaves her view alone. A dim header row at the top now shows the most recent prompt that has scrolled out of sight above. She clicks it and lands on that prompt.

Claude's reply there contains an underlined file path. Clicking such a path, or a file link in a tool call, opens a file from the working directory beside the conversation; on macOS in Ghostty or Warp, the gesture is `Cmd` plus click. Her setup meets all the conditions: a git repository, at least 110 columns, a terminal other than the VS Code integrated terminal, and v2.1.335 or later. The file opens next to the transcript.

Meanwhile the `Jump to bottom` button floating over the transcript's bottom edge shows `3 new messages`. Claude finishes streaming, and her view still doesn't move.

To return, she reads the button's hint. On macOS it suggests clicking, or `Fn+↓` to scroll, and not `Ctrl+End`, which a Mac keyboard can't deliver to Claude Code. Had she rebound `scroll:bottom`, the hint would show her chord, as it would on any platform. She clicks the button and following resumes; scrolling to the bottom would have done the same.